**How do I remove a credential from a vault with the Claude API?**

*I stored a credential in one of my vaults and no longer want it there. Which call gets rid of it?*

Use the Delete a Credential endpoint, which is part of the Claude API's beta surface. Send an HTTP `DELETE` to this path:

```
DELETE /v1/vaults/{vault_id}/credentials/{credential_id}
```

Replace `{vault_id}` with the vault that holds the credential and `{credential_id}` with the credential you want removed. Anthropic's example request sends the beta header `anthropic-beta: managed-agents-2026-04-01` along with `anthropic-version: 2026-10-21`. When the call succeeds, the API answers with a confirmation object whose `type` is `"vault_credential_deleted"`.